**Who in our company can issue the key for the Claude Enterprise project tag endpoints, and is there anything I should tell them up front?**

Your primary owner issues it. The project tag endpoints, which are in beta, require an Enterprise Admin API key, and the primary owner creates it in claude.ai within the organization that holds the projects you plan to tag.

Tell them every scope (permission on the key) that you need before they create it, because a scope can't be added to an Admin API key later. For project tags that means `read:project_tags` for `GET` requests, `write:project_tags` for `POST` requests, and `read:analytics` if you'll get project IDs from the Analytics API.